**Q: If I give someone Viewer access to a doc I made in Claude, they can only look at it on screen, right? No copies?**

Viewer allows more than that. The Viewer access level lets people open a Claude artifact and read its comments, and for most docs it also lets them export the doc as Word, PDF, Markdown, HTML or plain text. That export ability extends to people you invite from outside your organization. In addition, on most artifacts, Viewers who belong to your organization can download any files the artifact offers. Assume that a Viewer on a shared doc can usually take a copy of its content.